**Why flipping Push when actions required twice can be necessary**

The **Push when actions required** row in Claude Code's `/config` can display a value taken from `~/.claude/settings.json`, while notifications go by what is saved to the user's account. Changing the row stores a value on the account; when it already looks right, switching it and switching it back does the saving. The row shows up only if feature-flag fetching is on. Behind it is the setting for phone pushes about waiting permission prompts and questions, `inputNeededNotifEnabled`.